**Repeated explanations point to Agent Skill content**

Context, preferences and procedural knowledge come out naturally when you solve a problem with Claude by ordinary prompting, and whatever you keep repeating deserves attention. After a BigQuery session without any Skill, you might see that you supplied table names, field definitions, typical queries and a rule to always exclude test accounts. That material can be reused. A request to the same instance, known as Claude A, turns it into an Agent Skill: "Create a Skill that captures this BigQuery analysis pattern we just used. Include the table schemas, naming conventions, and the rule about filtering test accounts."